Marcus, a data analyst who works with a screen reader, tells a teammate that a control in her Claude Code add-on is read aloud as just "Go", which tells him nothing about what pressing it does.

The add-on is a Claude Code mod, a plugin whose `ui.render` hook returns a tree of elements, and the control is a `Button` with a `children` prop. In both the Desktop app and the VS Code extension, a screen reader announces such a button by its `label` prop. She never set one, so `label` defaulted to the text inside the children.

The fix is to set `label` to text that works as the button's name:

```js
label: 'Run nightly import',
children: 'Go'
```

This changes what VS Code users see too, because the extension draws `label` in place of the children. The Desktop app keeps drawing the children.